Versioning is useful when one long-lived object changes over time, and Claude Managed Agents treats agents that way. If a program builds a brand-new agent whenever it runs, the result is many separate objects instead of one agent with versions, and the versioning model is defeated. The intended approach keeps a single persistent agent, starts many sessions from its ID and edits that same agent when the model, prompt or tools need changing. The phrase for this lifecycle is "create once, run many, update in place".